A roster of user IDs and email addresses for one Claude Enterprise group is built from entries shaped like this, delivered oldest first:

```json
{
  "type": "rbac_group_member",
  "rbac_group_id": "rbac_group_01UvWxYzAbCdEfGhIjKlMn",
  "user_id": "user_01AbCdEfGhIjKlMnOpQrSt",
  "email": "jane@example.com",
  "created_at": "2026-04-07T12:30:00Z"
}
```

An Enterprise Admin API key with the `read:rbac_groups` scope can request them. The Admin API endpoint is `GET /v1/organizations/rbac_groups/{rbac_group_id}/members`, and the matching Python SDK call is `client.beta.organization.rbac_groups.members.list("rbac_group_01UvWxYzAbCdEfGhIjKlMn", limit=100)`.